**Q: I'm new to the Claude Compliance API. How can I see when an OAuth app gets a new client secret or loses one?**

The activity feed, `GET /v1/compliance/activities`, has a separate activity type for each event. A client secret is the credential that an OAuth app can authenticate with.

- `platform_oauth_app_client_secret_created` records that a client secret was created for an OAuth app, so the app can authenticate with it.
- `platform_oauth_app_client_secret_revoked` records that a client secret of an OAuth app was revoked, so the app can no longer authenticate with that secret.

The `activity_types[]` query parameter accepts an array of types, so you can filter for both. It cannot be combined with `exclude_activity_types[]`.